In a catering quote builder, event menus are saved on disk under meaningless names such as `a8f3c2.tmp`. The developer wants each one sent for Claude to read under a readable name and clearly marked as a PDF.

The Python form of the Claude Files API lets the caller state both. The `file` argument of `client.files.upload` takes a `(filename, content, content_type)` tuple, in that order:

```python
import anthropic

client = anthropic.Anthropic()
uploaded = client.files.upload(
    file=("menu.pdf", open("a8f3c2.tmp", "rb"), "application/pdf"),
)
```

The content here is a file opened in binary mode with `"rb"`. When there is no need to spell out a name and type, `file` also accepts an open binary file object by itself, or a `pathlib.Path`. These calls use `client.files` with no beta header on SDK 0.124.0 or later. Applications on Amazon Bedrock or Google Vertex AI cannot use the Files API.